# Design note: small interaction changes in the Claude Code terminal

Four changes to the Claude Code terminal interface in June 2026 altered what a click, a keypress or a typed word does.

**Opening links.** In fullscreen mode, version 2.1.181 (June 17, 2026) began requiring a modifier to open a URL: Cmd+click on macOS, or Ctrl+click. The stated aim was to match native terminal behavior, and a plain click no longer opens the link.

**Surfacing links.** A few days earlier, 2.1.176 (June 12, 2026) added `footerLinksRegexes`. The setting places link badges, matched by regex, in the footer row. Both user settings and managed settings can configure it.

**Triggering workflows.** The workflow prompt keyword once reacted to any mention of the word. Version 2.1.178 (June 15, 2026) narrowed it to explicit phrases like "run a workflow" or "workflow:" and gave it a purple shimmer highlight. A sentence that merely discusses a workflow stopped setting it off.

**Leaving the settings menu.** Version 2.1.183 (June 19, 2026) reworked the toggles in `/config`, the settings command. Two keys, Enter and Space, both change whichever setting is selected. Esc changed meaning: it saves and closes, where it previously reverted.

The link and workflow changes ask for a more deliberate action before something happens. The Esc change runs the other way, because leaving the menu keeps edits that would once have been dropped. Someone used to Esc as a cancel key in `/config` has to restore the old value by hand before closing the menu on 2.1.183 or later.